**Packaging instructions for Claude as a folder**

To give Claude a set of instructions it can use, an author writes them in Markdown, adds YAML frontmatter and saves the result as `SKILL.md` inside a folder. Anthropic calls that folder a skill in its "Complete Guide to Building Skills for Claude". Of the four components the guide lists, `SKILL.md` is the only mandatory one. The other three, the directories `scripts/`, `references/` and `assets/`, can be included or left out.